**Copied tags after a project upgrade**

Tag copying during a project upgrade decides how an upgraded project looks in a Claude Platform report by project tag (beta, header `analytics-usage-cost-2026-08-24`). The upgrade gives the project a `chan_` ID alongside the classic project's `claude_proj_` ID. When the classic project's tags were copied, usage from both IDs falls under one tag value until a tag changes on either ID. When they weren't copied, the `chan_` ID's usage has no tag value for the time before a tag is set on that ID.